**We're retiring a Slack channel that Claude Tag worked in and want a record of it afterward. What order do I do things in?**

Export first. Removing a channel from Claude Tag or disconnecting the workspace deletes Claude Tag transcripts (apart from what a channel removal leaves), and the Compliance API can't recover them. With a Claude Enterprise Compliance Access Key that has the `read:compliance_user_data` scope, fetch each session's messages from the remote session endpoints, paginating until `next_page` is `null`:

```bash
curl --fail-with-body -sS \
  "https://api.anthropic.com/v1/compliance/apps/sessions/remote/cse_01WpQrStUvXyZaBcDeFgHjK6/messages" \
  -H "x-api-key: $ANTHROPIC_COMPLIANCE_ACCESS_KEY" \
  -H "anthropic-version: 2026-10-21"
```

Then decide whether you need every post in the channel. Claude doesn't receive every Slack post, so the transcripts can't serve as the full channel record. Keep your own Slack history for that.